A ticket at a sheet-music retailer reads: "List everything our Python recommendation service can configure for Claude, and say what wins in a conflict." The service uses the beta `AnthropicGoogleCloud` client for Claude Models on Google Cloud (Anthropic managed).

There are four settings, each with its own environment variable:

| Setting | Environment variable |
| :--- | :--- |
| Project ID | `ANTHROPIC_GOOGLE_CLOUD_PROJECT` |
| Workspace ID | `ANTHROPIC_GOOGLE_CLOUD_WORKSPACE_ID` |
| Location | `ANTHROPIC_GOOGLE_CLOUD_LOCATION` |
| Base URL | `ANTHROPIC_GOOGLE_CLOUD_BASE_URL` |

When code and environment disagree, the value passed at client creation takes priority. This client uses `my-project-id` even if the environment names another project:

```python
from anthropic import AnthropicGoogleCloud

client = AnthropicGoogleCloud(project="my-project-id")
```

Location defaults to `global` and should stay there. An unset base URL is derived from the other three settings.